Checking the Computer Toolset Quickstart's VNC driver needs neither an API key nor a model. Eight calls go through the tool runner's entry point. An off-screen `left_click` (one pixel outside) and the unimplemented `zoom` are expected to be refused with `is_error`. The other six should be answered: a `screenshot`, a centre `left_click`, `type`, `key`, `wait` and another `screenshot`. Every `tool_result` is printed in the form a model would receive, minus the screenshot bytes, and any deviation produces a non-zero exit code. Anthropic calls this script `exercise`, run with `python exercise.py` or `npm run exercise`.